**The file store in self-hosted Claude Managed Agents**

The file store is a bucket or a directory of yours that holds the contents of files on a self-hosted Claude Managed Agents server. It comes into use if you turn on the Files API. The store carries each file's contents, while three details about the file are recorded in your database: its name, its size, and its owner.